A procurement manager at a furniture maker spends her mornings gathering supplier information from a dozen browser tabs, then repeats the same follow-up steps by hand. She wants one tool that can do the digging and take over the routine parts. You.com, an Anthropic customer, is built for this kind of work. Anthropic's customer story describes it as a "productivity engine" that helps millions of knowledge workers and businesses conduct research, solve complex problems and automate workflows with AI agents. You.com does this by drawing on large language models (LLMs), Claude among them. Its platform provides comprehensive answers and automates complex tasks, which covers both halves of her need: the research and the repeated steps that follow it.